**Three-run averages in Anthropic's prompt cache cost tests**

A three-run average underlies most cells of Anthropic's cache duration results for Claude Sonnet 5.5, and it cannot establish differences of a few percent. One comparison shows why. Without pauses, a session using keep-alive requests (extra calls that refresh the 5-minute prompt cache) sends none of them, so it is configured exactly like a plain 5-minute session. Even so, the costs of the two diverged by as much as 23% inside a single run of the triage job.